Late on a Friday, an engineer at a ticketing company pushes a configuration change to the Kubernetes stack that connects Claude to the support database. The new pods don't come up, but agents can still use the tools, so she considers leaving it until Monday.

With a Claude Enterprise MCP tunnel installed through Helm, a stalled rollout should be corrected immediately. The tools still work because the old pods are serving, and those pods serve only until they restart.

She starts from the status of a new pod, since each status has its own fix. `Pending`, for example, means checking that the cluster has room for the pod that a rollout adds, while `CreateContainerConfigError` means checking the connect token's Secret. For a status without a specific fix, `kubectl -n mcp-tunnel describe pod <pod>` names what to correct.